**Q: When developers hit a spend cap on our Claude apps gateway, what text do they see? Can I tell them where to ask for more?**

You can. Set `admin.blocked_message`, and the gateway appends your text to its spend-limit message:

```text
spend limit reached · resets Dec 1 · request an increase at https://go.example.com/claude-limits
```

For a cap above `"0"`, the message gives the UTC date on which that cap resets. A `"0"` cap isn't lifted by a reset, so its message has no date. When a developer exceeds several caps at once, the message describes the one that resets last. Gateway servers before v2.1.319 worded the message differently, naming the period and reset time.